Weak signaling is one possible cause when Claude skips material in an Agent Skill on Claude Platform. It appears in two forms. With "missed connections", Claude fails to follow references to important files, and the links might need to be more explicit or prominent. With "ignored content", Claude never accesses a bundled file, which might be poorly signaled in the main instructions. Ignored content has a second possible explanation as well: the file might be unnecessary.